An engineering manager at a game studio asks developers to begin each Claude Code session in Claude Desktop at the same setting in the effort picker. People change it for one hard bug, and she'd like the next session to begin from the team's choice without anyone having to remember.

The policy key `effortLevel` does this on Team or Enterprise plans. It is a string, null by default, that sets the default effort level for Claude Code sessions in Claude Desktop to `low`, `medium`, `high`, `xhigh` or `max`. The managed value applies fresh at the start of every session, even if someone changed the level from the picker in an earlier session.

Her administrator deploys it by macOS configuration profile or by Group Policy or Intune on Windows. It requires Claude Desktop version 1.25927.0 or later and doesn't apply to Cowork sessions in Claude Desktop.